**Feature branches in our repo are getting Anthropic tokens through GitHub Actions. We ship from a protected branch and want only that one trusted. Which setting?**

Add a `ref` entry under `match.claims` in the federation rule. That rule is the part of Workload Identity Federation (WIF) that compares the claims in GitHub's identity token with what you trust before a Claude API access token is issued.

```json
{
  "match": {
    "subject_prefix": "repo:your-org/your-repo:*",
    "claims": {
      "ref": "refs/heads/main"
    }
  }
}
```

Use `refs/heads/main` when main is the protected branch, or substitute your release branch. With the rule pinned this way, feature branches do not match, and neither do pull-request runs.